# Review: a shared-PC checklist for Claude for Outlook

A team that shares one Windows PC drafted this checklist for passing the Claude for Outlook add-in to the next user:

> 1. Turn off "Always allow mailbox search" in Settings to reset all approvals.
> 2. If the permission mode menu is hidden, there is nothing left to reset.
> 3. Clear each connector's "Always allow" choice in Settings.
> 4. If unsure, clear the Office add-in cache, which affects only Outlook.

**Line 1 overstates the effect.** The switch clears mailbox search only. The checklist also needs "Ask before edits" selected in the permission mode menu (in the row with the + button at the message box), and each allowed connector switched off under +, then "Connectors". Anyone who selected "Always allow on this device" for working across open Office apps should turn off "Let Claude work across files" in Settings, so that Claude asks again once it is turned back on.

**Line 2 is wrong.** A hidden menu means that administrator settings keep Claude asking before edits. A mode chosen earlier on this PC is still stored, and it returns for a person whom those settings don't cover, or after the administrator removes them. Deleting the add-in's data on the device erases it.

**Line 3 describes a setting that doesn't exist.** Nothing in the add-in clears that choice. Deleting the add-in's data on the device does.

**Line 4 understates the cost.** Clearing the Office add-in cache on Windows does remove connector "Always allow" choices and a saved permission mode. It also deletes chat history, memory notes, uploaded skills, connector registrations, and settings, and it does so for every Claude for M365 add-in using the same storage.